# Which log record to send Anthropic for each Claude Tag federated connection type

Federated agent access in Claude Tag supports four kinds of connection, and each leaves its evidence of a failure in a different place on your side. Once the troubleshooting entries for federated agent access have failed to fix a problem, the next step is a report to your Anthropic account team. Choose the record to include by the type of connection that failed.

| The failing connection | The record to include |
| :- | :- |
| Gateway | The line from your gateway's log |
| AWS role | The CloudTrail event |
| Google Cloud identity | The audit log entry |
| Authorization server | The request and response your server logged |

**AWS role.** When AWS STS refuses to issue credentials for Claude's token, CloudTrail shows an `AssumeRoleWithWebIdentity` event for the role with an error code such as `InvalidIdentityToken` or `AccessDenied`.

**Google Cloud identity.** The record comes from Cloud Audit Logs. The Security Token Service API entry covers the token exchange, and the IAM Service Account Credentials API entry covers impersonation if you named a service account.

**Authorization server.** Both halves of the exchange belong in the report. A rejected grant appears in your log as a `POST` to the token endpoint answered with a 4xx, typically `{"error":"invalid_grant"}`.

**Gateway.** The relevant line is the one your gateway wrote for the failing request.

One rule covers all four types: a token itself never goes into the report, so remove any token that a record contains before you send it.